**Playable ad production compared: manual work versus Sett with Claude**

Playable ads are interactive mini-games that mobile game studios use to acquire users. Because studios cannot predict which creative will win, they have to test dozens of concepts to find the few that drive performance, so production speed matters. Anthropic's case study on Sett contrasts the manual approach with Sett's Claude-based system, in which Opus 4.5 served as the core model.

| | Before Claude | With Claude in Sett's agentic system |
|---|---|---|
| Who does the work | Humans plan, design, code creatively and iterate | Claude orchestrates the entire workflow and delegates specific tasks to specialized diffusion models, using them as tools |
| Full production | About a month per ad; manual production can take a month or more | Papaya's Daniel Fridman: weeks or months have become days |
| Last-mile work (human effort left after the AI's portion) | About one week per ad | 75 minutes |

Fridman is Performance Lead at Papaya, a Sett customer. In his words, Sett "helped us test bold ideas, adapt to new trends, and stay ahead of the game. What used to take weeks or even months now takes days."

Results at another studio were reported in terms of budget. For one game studio, Sett-generated ads powered by Claude drove 90% of ad spend. The two leading ad concepts commanded about a quarter of all spend and produced the highest return on ad spend. These spending figures describe that single studio.